Claude Tag, the product for working with Claude in a team's workspace channels, remembers corrections. When someone tells Claude to do something differently, Claude keeps that in mind for next time. As a result, Claude fits the channel better the longer the team works with it. Anyone on the team can shape its work in this way just by asking.